**How to make Agent Skills available to Claude through the API**

An Agent Skill is a package of instructions, metadata and optional resources that Claude uses when a request calls for it. The way you attach one depends on which product you are building on.

*With the Messages API*

1. Choose the Skills the request needs. They may be Anthropic's pre-built Agent Skills, which cover PowerPoint, Excel, Word and PDF tasks, or custom Skills you have uploaded through the Skills API.
2. List each Skill in `container.skills`, giving its `type` and its `skill_id`.
3. Include the code execution tool in the request. Skills run inside that tool's container, so both pieces are required.

*With Managed Agents*

You have two routes. Attach skills in the agent's `skills` array, or load them from a GitHub repository that is mounted on the session.

*After setup*

Once a Skill is available in the environment, Claude uses it automatically when it is relevant to what was asked. This holds equally for pre-built and custom Skills, which work the same way.

*Outside the API*

The pre-built document Skills are offered on claude.ai and on some cloud platforms as well as on the Claude API. Custom Skills, which package domain expertise and organizational knowledge, have two creation paths besides the Skills API: you can create them in Claude Code, or add them in claude.ai settings.